`cache_control` blocks mark prompt content for caching, and in Claude's Message Batches API they should be identical in every Message request of a batch. Alongside that, structure the requests so they share as much cached content as possible. Both steps raise the likelihood of cache hits, which are best-effort in batches. A shared block in Python looks like this:

```python
{
    "type": "text",
    "text": "<the entire contents of Pride and Prejudice>",
    "cache_control": {"type": "ephemeral"},
}
```